**Second model rejects my `thinking` value. Can I delete the field and keep the credit token?**

*The refused Claude request was sent with `fallback-credit-2026-07-01`.*

With that token, no. Leaving out a field that the fallback model rejects is allowed only when the token came from a request with the `server-side-fallback-2026-07-01` beta. Such a token lets the retry omit `thinking`, `output_config.effort` or `output_config.task_budget` when the fallback model rejects that value. The field has to be removed, and substituting another value is not allowed.

For any other token, yours included, a rejected setting leaves no valid retry, apart from effort and speed, which have their own rules. Send the retry without the token. Note that `server-side-fallback-2026-07-01` returns a 400 error on Amazon Bedrock and Claude Models on Google Cloud (Google managed).